**Why Claude Code can't exchange files with a connected app**

When Claude Code fails to send or save files with a connected app, look at authentication and at three settings. A session that uses an API key or runs through a cloud provider has no access, so sign in with a Claude account. Having `DO_NOT_TRACK`, `DISABLE_TELEMETRY`, or `CLAUDE_CODE_DISABLE_NONESSENTIAL_TRAFFIC` set also blocks it, since each one individually disables the beta feature called file transfers with connectors.